A privacy counsel opens the first AI impact assessment that his plugin drafted and sees a generic layout, nothing like the documents his company usually circulates.

The likely cause lies in setup. In the `ai-governance-legal` plugin from Anthropic's claude-for-legal repository, the impact assessment format comes from the seed assessment, a prior assessment that the user provides during setup. When none is provided, the plugin uses a baseline structure.

To improve it, he finds one prior impact assessment and re-runs setup with it as the reference:

```
/ai-governance-legal:cold-start-interview
```

The interview reads the seed documents and learns the team's house style. Later runs of the assessment command then follow that format:

```
/ai-governance-legal:aia-generation "AI-powered resume screening for HR"
```